No input from you is needed in one failure case in Claude Managed Agents (beta): the agent's turn failed, but a workflow run (one execution of the agent's multi-agent program) ended with a result the agent hasn't read. The server starts another turn itself, so watch the session go `running` and wait for it to idle again. When it stays idle, the job is yours. Find the `session.error` sent before the idle, correct the problem, and follow with a `user.message` or inspect every run's `result` directly. Both cases follow an idle with stop reason `retries_exhausted`.